Where does an extra system instruction go once a Claude API conversation in C# is under way? It belongs directly behind a user message in `Messages`. From there two layouts work: nothing follows it, or an assistant turn does. The original system prompt stays in `System` untouched. Anthropic's C# SDK models this entry as `SystemMessageParam`.

```csharp
List<MessageParam> messages = [new UserMessageParam { Content = "Draft the changelog." }];
messages.Add(new SystemMessageParam { Content = "Keep each entry to one line." });

AnthropicClient client = new();
var reply = await client.Messages.Create(new MessageCreateParams
{
    Model = "claude-opus-5-6", MaxTokens = 1024, System = "You are a technical writer.", Messages = messages,
});
```